Repeated questions about the overall state of things, triggered by two incidents running at once, led the invented web-shop team in Anthropic's On-Call Kit example to move beyond on-demand status. A week-long log in `weather-week.md` shows the result, with few posts, many cycles that stayed silent, and each skip explained, while `ONCALL.md` holds the targets for cadence. What the team adopted is the kit's optional weather routine.